**Q: I assumed `/skill-creator` was just there with nothing to set up. The single-agent-loop skill mentions it, so do I need to install anything?**

You do, because `/skill-creator` is a plugin. The single-agent-loop skill, in Anthropic's single-agent-loop-kit repository, gives this install command:

```
/plugin install skill-creator@claude-plugins-official
```

As the skill describes it, `/skill-creator` writes and audits skills. That fits the kit's fold step, in which a subagent is turned into a skill and tools inside the main agent. It is one of six commands that the single-agent-loop skill hands work to where they do the job better than its own step files.